The QuickDesign skill allows Claude to add 1-2 seconds of padding to a Seedance 2.0 segment in only two situations. One is when the action description includes a meaningful gesture or beat after the speech, such as a turn to camera with a smile, which needs about 1s. The other is when the closing segment needs visual breath, 1s, to land the CTA (call to action). The skill warns against padding just to "be safe", because Seedance fits the audio to the requested duration.